Writing a one-page guide for hospital office staff, a trainer named Gwen needs to explain the labels that appear after someone uploads a skill. People mostly want to know whether they can go ahead and use it.

The labels come from skill scanning in Claude Desktop on third-party (3P), which checks user-added skills for malicious content and, in Claude Desktop 20.10192.0 or later, uploaded plugins too. Every scan ends in one of four results:

* **Pass**: the skill or plugin can be used.
* **Caution**: it can be used, although the scan couldn't rule out a concern.
* **Blocked**: the saved version failed the scan and can't be used.
* **Not reviewed**: the scan produced no result, and the saved version can't be used.

Gwen's guide can tell staff to correct and re-upload after **Blocked**, and to click **Retry** after **Not reviewed** once the cause is fixed.